**Questions and answers about Anthropic's reporting APIs**

*Is there a single API that reports everything about my organization's use of Claude?*
No. Anthropic divides reporting among four APIs. Claude Code sessions, code changes and tool usage come from the Claude Code Analytics API. Token usage and costs come from the Usage and Cost Analytics API. Engagement, adoption and cost data come from the Claude Enterprise Analytics API. Audit and compliance data come from the Compliance API.

*What do the Claude Enterprise Analytics API endpoints return?*
They serve three kinds of data for Claude Enterprise organizations: engagement, adoption and cost. The coverage is organization-wide and spans Claude products such as chat, projects and Claude Code. It includes user activity, active-user summaries, project, skill and connector usage, and cost and usage reports.

*Does that API see all Claude Code activity?*
It returns no Claude Code activity for usage that goes through Amazon Bedrock. With customer-managed encryption keys, `lines_of_code` and `commit_count` in `claude_code_metrics.core_metrics` can be zero, and `pull_request_count` can be lower than the real number.

*Who creates its key?*
The primary owner creates an Analytics API key on the API settings page in claude.ai. It is an Enterprise Admin API key with the `read:analytics` scope.

*Do the analytics keys cover audit data too?*
Plan for that access separately. The Compliance API has a setup of its own and uses its own key types.

*Can I look at adoption without writing code?*
Yes. The Analytics dashboard in claude.ai shows engagement and adoption data in the product.